To set one fiat price for an asset over a period in TRES Finance, Claude needs the asset's integer `assetClassId`, which comes from an `assetClass` query by symbol run beforehand. It also supplies a `currency`, a `startDate` and `endDate`, and a floating-point `unitPrice`, and it may add the optional Boolean `updateExistingFiat`. The response reports `success` and a `message`. In the tres-cost-basis skill of the TRES Finance plugin for Claude Code, these are the inputs and outputs of the `bulkFiatEdit` mutation.

```json
{
  "assetClassId": 42,
  "currency": "USD",
  "startDate": "2024-01-01",
  "endDate": "2024-01-31",
  "unitPrice": 1.0,
  "updateExistingFiat": false
}
```